Unassigned, as a seat tier value in Claude for Government, marks a member who can sign in but is offered no models in Claude Desktop. The seat tier is what decides which models a member can use. An owner fixes this on the Users page by choosing a tier from the Seat tier dropdown. The change applies at once, and the models appear the next time the member starts Claude Desktop.